**Opening or inserting a Claude-written email in Outlook**

Pressing the button to open or insert an email that Claude drafted in Outlook reports four things to Anthropic, provided the draft is not yet saved in the mailbox. One is the HTML size, placed in one of five ranges. Two more are the presence of a table and the presence of a bulleted or numbered list. The last is whether the add-in altered how the lines are written to stay within Outlook's size limit. All four belong to the diagnostic metrics of Claude for M365.